**Coming from APIs with an "add item" call: can I pass `repositories=["acme/web"]` to give Claude write access to one more repo in a Claude Tag Bundle?**

That request would leave `acme/web` as the only entry in the write access list, because an update removes everything left out of a list you send. Include every current entry plus the new one. If the list now holds `acme-labs/*` and `acme/api`, the Python call is:

```python
import anthropic

client = anthropic.Anthropic()

result = client.beta.organization.claude_tag.bundles.repositories.update(
    "capp_011CZkZjLP1cWxj5EtMmdgbq",
    repositories=["acme-labs/*", "acme/api", "acme/web"],
)
```

The read-only list isn't sent, so it stays unchanged. The new repository must be in a connected GitHub organization where Claude's GitHub App reaches it. The Claude Tag API is in beta, for Claude Enterprise organizations only.